**Testing both kinds of thinking output from Claude**

An Amazon Bedrock application that uses Claude's extended thinking can receive reasoning in two forms. One is readable reasoning content. The other is an encrypted `redactedContent` field, returned when safety systems flag the thinking. Testing should cover each form. Because redaction happens only sometimes, a developer needs a way to trigger it on purpose, and a special test string does this by forcing Claude to respond with redacted content.